An engineering manager is drafting a one-page guide for her team. Some developers work only on laptops, one keeps everything on a remote dev box, and others want to hand off tasks or work from a browser. She needs to know where Claude Code can actually run their code.

Claude Code offers four execution environments, meaning the machines where Claude edits files and runs commands:

- **Local**, the default, runs code on the developer's own machine.
- **Cloud** runs it on Anthropic-managed VMs or on self-hosted environments that the organization operates.
- **SSH** runs it on a remote machine the developer can log in to over SSH, worked on from the desktop app.
- **Remote Control** runs it on the developer's own machine, controlled from a browser.

Her guide can match laptops to Local, the dev box to SSH, handed-off tasks to Cloud, and browser fans with local files to Remote Control.